Rakuten, in the words of its General Manager of AI for Business, Yusuke Kaji, does not regard AI agents as future colleagues, and it does not regard them as competitors either. Asked by Anthropic about the end state the company is building towards, Kaji said of agents: "They are systems around us." He made the remark in a Q&A about Rakuten's use of Claude Managed Agents.